**The rewind menu in Claude Code**

The rewind menu is the Claude Code tool for course-correcting a session. It belongs to the set of steering techniques for long sessions, together with plan mode for scoping work and directed compaction for keeping what matters in summaries. The Claude Academy course Claude Code in Action teaches how to use it.